**How many settings do I change per workspace when I move buckets?**

One or two, depending on where the old bucket appears. A workspace using Enterprise Frontier Safeguards (EFS), a beta on Claude Platform, can reference your Amazon S3 bucket in two places in the Claude Console. You always choose the replacement under **Sealed Safety Data storage**. Then check whether the old bucket is also selected for the workspace's Transcripts and Safety Cases. If it is, choose the replacement under **Safety Case and Transcript storage** too. Saving comes after the selections are made.